The IBISWorld plugin for Claude supports three tasks, according to its marketplace listing: sizing markets, forecasting trends and assessing risk. The listing places this work in banking, consulting, accounting, sales and other strategic workflows. It adds that users can do all of it "without ever leaving Claude".